`AnthropicGoogleCloud`, the Anthropic Python SDK client for Claude Models on Google Cloud (Anthropic managed), chooses its credentials by a fixed precedence in which the first match wins:

1. `token_provider`, a callable that returns a GCP access token.
2. `credentials`, a `google.auth` Credentials object that is refreshed as needed.
3. Application Default Credentials, the credentials found by `google.auth.default()`.

The one exception is `skip_auth=True`, under which this order does not apply.